The team-chat skill of the partner-built Zoom plugin, kept in Anthropic's knowledge-work-plugins GitHub repository, lists repeated webhook delivery as a pitfall of multi-step workflows on the Zoom Chatbot API. A webhook is an event notification sent to an app, and the skill warns that webhooks can be delivered more than once. Its remedy is to de-duplicate them by event ID, on the condition that an event ID is available.